**Share cloud sessions**, the organization setting in **Organization settings > Data and privacy** on claude.ai, affects Claude Code session links that already exist as well as new ones. With the setting off for the organization, recipients can't open links to shared sessions. To fix this, ask an Owner of the organization to turn the setting back on.